On a whiteboard, a developer is drawing the request flow for a ski-wax recommendation bot that should recall which waxes worked on which snow. She wants to label the one arrow that saving and recalling notes travels along, with its data handling status beside it.

The Claude memory tool stores such notes as files under `/memories`. Its data handling status applies to the Messages API endpoint `/v1/messages` with the `memory` tool, and no other endpoint is listed as applicable. There the tool is HIPAA eligible and eligible for zero data retention, with restrictions for Covered Models.

Claude requests each file operation, her application runs it on its own storage, and the outcome returns in a `tool_result` block. A failed lookup sets `is_error` to `true`:

```json
{
  "type": "tool_result",
  "tool_use_id": "toolu_01C4D5E6F7G8H9I0J1K2L3M4",
  "content": "Error: The path /memories/notes.txt does not exist",
  "is_error": true
}
```